The Claude marketplace listing for IHME GBD, a connector to the Institute for Health Metrics and Evaluation's Global Burden of Disease (GBD) study, offers four example questions. They are "What are the top causes of death in Nigeria?", "How has life expectancy in China changed over time?", "Which risk factors drive the most cardiovascular disease in Latin America?" and "Compare child mortality across India's states."